For a Slack channel set up under two workspaces of one Enterprise Grid, an inherited-values read may say that Claude is on while Claude actually follows only the organization's Slack defaults, a gap that no Claude Tag API response reveals. The reported `true` is stored for the channel under the other workspace, and it outranks the Slack defaults when neither the channel nor its own workspace sets a value. Only `enabled` (`Enabled` in C# and Go) crosses Grid workspaces like this. The API is a beta for Claude Enterprise organizations.